**Q: There's a block with a warning sign above the header of my draft AI policy from the ai-governance-legal plugin. What is it telling me?**

That is the reviewer note, which the policy-starter skill places above the draft's header, following the `## Outputs` section of your practice profile. It has five lines. **Sources** shows whether web search was used or the cites come from training knowledge. **Read** lists the practice profile and the number of published model policies. **Flagged for your judgment** counts the inline `[review]` items and the open questions per section. **Currency** gives the date since which developments were searched. **Before relying** says the document is a draft, to be brought to the approver named in the practice profile and not distributed until adopted.